The Claude Enterprise Analytics API is the interface that enterprise administrators use to pull Claude for M365 usage into a business intelligence (BI) or reporting pipeline of their own. Claude for M365 means the Office add-ins Claude for Excel, PowerPoint, Word, and Outlook. The API applies only where users sign in with their Claude accounts directly. It is not the usage record for deployments that connect through a third-party platform such as Amazon Bedrock, Google Cloud Vertex AI, Microsoft Foundry, or an LLM gateway.